Half the instructions for a campground reservation assistant describe fire rules, pet policies and site maps, and its developer assumes that cutting them will make campers wait less. She asks whether the text she sends to the Claude API could be shorter.

Whether it helps depends on which part of the wait a shorter prompt moves. `/claude-api latency-optimize` treats the question under its Input tokens lever and answers for her code first, covering three points: what the prompt holds, what could go, and which part of the wait a shorter prompt affects. Where the prompt text itself turns out to be the lever, findings from `/claude-api prompt-audit` are folded into the same answer. Each suggested cut remains a proposal until her eval, the project's quality check, shows that quality held and a measurement shows the wait fell on this workload.